On a Mac, a platform engineer runs Claude Code's sandbox with traffic going through a custom intercepting proxy, and `terraform` and `gh` can't verify TLS certificates. Claude Code 2.1.69 added a setting for this case: `sandbox.enableWeakerNetworkIsolation`. It allows Go programs such as `gh`, `gcloud` and `terraform` to verify TLS certificates when a custom MITM (man-in-the-middle) proxy is used with `httpProxyPort`. Two limits matter to him. The setting is macOS only, so it does nothing for teammates on other systems. And it addresses the specific combination of Go programs and a custom MITM proxy configured through `httpProxyPort`. As its name says, it enables weaker network isolation.